While debugging her help-desk agent, Priya prints the request sent for the fifth ticket and finds the first customer's drafted reply still in it, along with everything from tickets two through four.

She is seeing two linked effects of running a Claude tool loop without compaction. The first is context pollution: results from a finished task, such as one ticket's classification and drafted response, stay in context while the next ticket is processed. The second is compounding cost: by ticket five, data from all four previous tickets travels with every API call.

Context compaction clears the history and resumes from a summary once a token threshold is exceeded. With the Anthropic Python SDK (0.74.1 or later), Priya passes `compaction_control={"enabled": True, "context_token_threshold": 5000}` to `client.beta.messages.tool_runner`, the setting used in a Claude Cookbook tutorial from November 24, 2025. If she moves to Opus 4.6, server-side compaction is recommended.